A thinking budget of 1000 is too small for an older Claude model, and a budget of 8000 is too large when `max_tokens` is also 8000. The Claude API requires at least 1024 and strictly less than `max_tokens`. These rules apply to models that use a fixed budget in place of adaptive thinking. The budget is `N` in `thinking: {type: "enabled", budget_tokens: N}`, which becomes a dict in the Python SDK:

```python
max_tokens=8000,
thinking={"type": "enabled", "budget_tokens": 1024},  # smallest allowed budget
```